At a manufacturing firm, every server reaches the internet through a corporate proxy. Ingrid, the IT administrator, is deploying machines to run Claude Code cloud tasks and wonders whether each task needs its own proxy setup.

Claude Code self-hosted environments (public beta on Team and Enterprise plans, off by default) support corporate egress proxies. The runner, which executes sessions, and the optional autoscaling orchestrator, which starts runners, both honor proxy and mTLS environment variables such as `HTTPS_PROXY` and `NO_PROXY`. Ingrid sets them in each process's environment: in the runner's, and separately in the orchestrator's.

The variables cover control-plane calls, the built-in clone for HTTPS remotes, and the orchestrator's SCM connector WebSocket, although that connector isn't available and its tunnel doesn't open. Sessions inherit the variables from the runner. The proxy must not buffer responses, because session streaming uses server-sent events over HTTPS.